**Making custom middleware run on fallback retries too**

Suppose you have middleware that must process every request a Claude SDK sends, including the retries that follow a refusal. Add it later in the registration order than the component that issues those retries, because a retry goes through later middleware only. The issuing component, in turn, belongs on the client, where it sees each request ahead of any rewrite by a cloud platform's client. That component is the client-side refusal fallback middleware, which is in beta.